**Claude API webhooks: which events cover agents?**

*Need the list of agent webhook event names. Also, are archiving and deleting the same event?*

There are four agent event types in the Claude API's beta webhooks: `agent.created`, `agent.updated`, `agent.archived` and `agent.deleted`. Archiving and deleting are distinct types, so handle both if you care about both. The name arrives in `data.type` of the `BetaWebhookEvent` payload. All four carry `agent_id`, the ID of the agent that triggered the event, next to `organization_id` and `workspace_id`. Read `agent_id` rather than the deprecated `id` in the same object. In Python:

```python
AGENT_EVENTS = {"agent.created", "agent.updated", "agent.archived", "agent.deleted"}

data = payload["data"]
if data["type"] in AGENT_EVENTS:
    print(data["type"], data["agent_id"])
```